**Quick sanity check: I have separate timings for each tweak, so I'll sum the savings in a spreadsheet and call that our new latency. Fine?**

That total isn't a result. In a measured latency search for a Claude API workload, a stack of changes counts only once that exact configuration has been measured. Changes interact, so effects measured one at a time can't be assumed to add up.

The model matters as well. A change measured on one Claude model is only an estimate on another, so timings from the baseline model don't carry over as facts to the one you end up choosing. Switch the changes on together, run that combination on your eval with the model, effort and thinking settings you intend to use, and report what you measure.